Four paths are offered to a lawyer whose research query produced thin coverage during brief drafting. The first is a broader search query and the second is another research tool. The third is a web search, whose results carry the tag `[web search — verify]` and need checking against a primary source before reliance. The fourth is to stop and leave in place the `[CITE NEEDED]` marker, which signals a citation not yet pinned. Claude is to present these choices, after stating the result count and the tool used, under the brief-section-drafter skill of Anthropic's claude-for-legal litigation-legal plugin.